**Two cache columns stuck at zero**

Priya maintains the LLM gateway at an insurance company. Her Cowork dashboard shows plenty of tokens written to cache, yet the columns for short-lived and long-lived cache writes read zero on every row.

Those columns come from the `api_request` event in Cowork's OpenTelemetry monitoring (Team and Enterprise plans). `cache_creation_5m_tokens` is the portion of `cache_creation_tokens` written with a 5-minute cache lifetime, and `cache_creation_1h_tokens` is the portion written with a 1-hour lifetime. Claude Desktop 3.1623.0 and later send them.

Both are `0` when the API response doesn't report the split, even when `cache_creation_tokens` is above zero. Because her deployment uses an LLM gateway, Priya should confirm that the gateway returns the `cache_creation` object in each response's `usage`.